**Q: If an AI's answer is neatly organized, sounds sure of itself, and even includes citations, I can assume it's right, can't I?**

Claude Academy treats that as a question to examine, and it has a resource devoted to it. "Can you trust what AI tells you?" starts from exactly the case you describe: you ask an AI something, and the answer comes back confident, well-organized, and maybe even cited. It then addresses whether you can trust that answer. You will find it in "Learning the basics," the first part of Claude Academy's "How AI works" collection. A related resource in the same collection, "Why do AI models hallucinate?", offers tactics for spotting hallucination in your conversations.